To tell an agent in a Claude Managed Agents session to "Review the auth module" from Go, build the event from the inside out. The string fills the `Text` field of a text block, the block is assigned to `OfText` within a `Content` entry, and the content forms the user message params. Those params are attached to the event passed to the beta method `client.Beta.Sessions.Events.Send` under the field `OfUserMessage`.

```go
block := &anthropic.BetaManagedAgentsTextBlockParam{Text: "Review the auth module"}
msg := &anthropic.BetaManagedAgentsUserMessageEventParams{
    Content: []anthropic.BetaManagedAgentsUserMessageEventParamsContentUnion{{OfText: block}},
}
_, err = client.Beta.Sessions.Events.Send(ctx, session.ID, anthropic.BetaSessionEventSendParams{
    Events: []anthropic.BetaManagedAgentsEventParamsUnion{{OfUserMessage: msg}},
})
```